**Q: We use a hosted CI service. A colleague says registering its token issuer with Anthropic is enough to trust only our jobs, and that the API blocks overly loose rules anyway. True?**

Neither claim is safe. A hosted CI service's issuer serves many customers, so a Workload Identity Federation rule that doesn't name your own organization, project, or repository on that platform would accept tokens from all of them. Every rule on such an issuer needs that pin. The Claude API does refuse unpinned rules on certain shared issuers, GitHub Actions and GitLab.com among them, but you can't count on the check for other issuers. Write the restriction yourself, preferably with claims that hold IDs, such as `repository_id` on GitHub Actions.